A DevOps engineer at an architecture firm is wiring a build pipeline that should publish new plugin versions to the firm's Claude Enterprise organization after each merge. The upload step is written, but she has no credential for it and does not know whom to ask.

The Plugins API requires an Enterprise Admin API key, and the organization's primary owner is the person who creates it. The key is scoped, which means that it carries named permissions, so her request to the primary owner should state what the pipeline does. `GET` endpoints accept the `read:plugins` scope. `POST` and `DELETE` endpoints accept the `write:plugins` scope, which covers her upload to `POST /v1/organizations/plugins/{plugin_id}/versions`.

Once the pipeline runs, versions that the key creates show it in `created_by` as an `api_actor` carrying its `apikey_` ID. Claude Platform (Claude Console) organizations cannot use this API.